Annika joined an architecture firm that uses Claude on an Enterprise plan. At her last job she had Claude deliver a briefing each morning, but on her new work account she can't get into Cowork and keeps hunting through her own settings for a switch.

The decision isn't hers to make. On Claude Team and Enterprise plans, admins control access to Cowork, so Annika should ask an admin at her firm. The settings are covered in the guide "Manage Cowork on Team and Enterprise plans (Legacy)."

Scheduled tasks, the feature behind her old morning briefing, are available on all paid plans, with extra conditions in the legacy interface, where the message box shows **Chat** and **Cowork**. In that interface, scheduled tasks on web and mobile are in beta on Team plans, and on Enterprise plans an owner needs to enable Cowork there first.